Deciding which inputs Claude can cite happens block by block when you call the Claude API from C#. If a message holds a document and a search result and both should be citable, both blocks need the option. The document sets `Citations = new CitationsConfigParam { Enabled = true }`, and the search result may use the target-typed `new()` spelling.

```csharp
Content = new List<ContentBlockParam>
{
    new DocumentBlockParam
    {
        Source = new PlainTextSource("The library opens at nine."),
        Title = "Opening hours",
        Citations = new CitationsConfigParam { Enabled = true },
    },
    new SearchResultBlockParam
    {
        Source = "https://docs.example.com/api",
        Title = "API Reference",
        Content = [new() { Text = "Rate limit: 1000 requests per hour." }],
        Citations = new() { Enabled = true },
    },
    new TextBlockParam { Text = "Summarize both." },
},
```